`stream`, `speed` and `fallbacks` are three Messages API parameters that a request in Claude's Message Batches API can't set. A fourth restriction applies to a value: `max_tokens` is usable in a batch, but not as `max_tokens: 0`. The Batches API runs groups of requests asynchronously through `POST /v1/messages/batches` and supports most other Messages API features, apart from async tools.